**Comparing build-mcp-app and build-mcpb**

The MCP Server Dev plugin for Claude covers three kinds of MCP (Model Context Protocol) server: remote streamable-HTTP servers, interactive MCP apps with embedded UI widgets, and MCPB bundles for local machine access. Two of its skills, `build-mcp-app` and `build-mcpb`, correspond to the second and third kinds, and they solve different problems.

| | `build-mcp-app` | `build-mcpb` |
|---|---|---|
| Purpose | Adds interactive UI to a server | Packages a local stdio server with its runtime |
| Result | Widgets rendered directly in chat | An installable MCPB bundle |
| Command | `/mcp-server-dev:build-mcp-app` | `/mcp-server-dev:build-mcpb` |

With `build-mcp-app`, the concern is what a user sees and operates. The skill adds form widgets, searchable pickers, confirmation dialogs, charts and live-updating status displays, all shown in the chat itself through sandboxed iframes. A developer invokes `/mcp-server-dev:build-mcp-app` when a server needs something like a contact picker or a confirmation dialog.

Distribution is the concern of `build-mcpb`. An MCPB bundle holds a local stdio server together with the runtime it depends on, so the user's machine requires neither Node.js nor Python. A developer invokes `/mcp-server-dev:build-mcpb` to turn a local server into a bundle that can be distributed.